To put one message in front of every user of Claude Desktop on 3P while letting each person close it, an administrator sets the object key `organizationAnnouncement`, which has existed since version 5.1231.0. No announcement appears until the key has a value. Users see a signature on the message: either "From your organization", or "From" plus the organization's name as configured in `deploymentDisplayName`. In the app the setting is called "Organization announcement".